A chemistry-literature assistant holds long threads that began on Claude Mythos Preview, and its developer must pick a model to continue them without losing what Claude already worked out. That reasoning lives in thinking blocks, which the code sends back with the history, and each Claude model reads only some other models' blocks.

For Mythos Preview the choice is short: the reasoning survives only if you move to Claude Fable 5 or Claude Mythos 5. Any other destination answers without it.

Those two models have a defined reading list. Fable 5 and Mythos 5 read blocks only from each other, Mythos Preview, Claude Opus 5, and the group made up of Claude Opus 4.8, Claude Sonnet 5, Claude Haiku 4.5, and earlier Opus, Sonnet, and Haiku models. A thread moved to Fable 5 from Claude Opus 5.5, for instance, goes on without Opus 5.5's reasoning.